**Post-incident review: a system prompt was treated as an approval gate**

*Context.* A team built a data-cleanup agent on Claude Managed Agents (beta, header `managed-agents-2026-04-01`) with the Python SDK. Its runbook stated that workflow runs, the background programs that run many agents and combine their results, could never start without sign-off. An internal check showed that the statement had no technical basis.

```python
agent = client.beta.agents.create(
    name="Data cleanup",
    model="claude-sonnet-5",
    system="Before you start a run, describe its phases and how many agents each one runs. Then wait for my go-ahead.",
    multiagent={
        "type": "multiagent_20261001",
        "advisor": {"type": "enabled", "model": "claude-opus-5-6"},
    },
)
```

*Finding 1: runs were available.* The block sets only `advisor`. Under `multiagent_20261001`, `subagents` and `workflows` then keep their defaults, and both are enabled. This type and advisor models are unavailable on Amazon Bedrock.

*Finding 2: the agent decides.* Enabled workflows give the agent the ability to start runs, and the agent determines when to use it. The system prompt guides the decision, as does the `user.message` that describes the work, which can also ask for a run directly.

*Finding 3: the wait is only a request.* Asking for a plan first is a legitimate instruction, but the platform has no approval step before a run starts. Nothing enforces the go-ahead. Permission policies do not fill the gap, because they apply to the tools that a run's agents call and not to starting the run.

*Actions.* The runbook now describes the instruction as guidance. For a second agent, which should consult its advisor and do all the work itself, the team disabled both settings:

```json
{
  "multiagent": {
    "type": "multiagent_20261001",
    "workflows": { "type": "disabled" },
    "subagents": { "type": "disabled" },
    "advisor": { "type": "enabled", "model": "claude-opus-5-6" }
  }
}
```